A network that sends outbound traffic through a corporate egress proxy can still host Claude Code cloud sessions. Control-plane calls, the built-in clone of HTTPS remotes and the orchestrator's SCM connector WebSocket (a connector that isn't available) all follow the configured proxy settings, and a runner passes those settings on to its sessions. The configuration consists of proxy and mTLS environment variables such as `HTTPS_PROXY` and `NO_PROXY`, set separately for the runner and for the optional autoscaling orchestrator. This applies to self-hosted environments, an off-by-default public beta for Team and Enterprise plans.